The Pennylane connector for Claude includes eight tools whose names start with "list", out of 24 tools in total. Like the rest of the connector, they give Claude read-only access to data in the Pennylane accounting platform. The eight are:

```
list_accounts
list_customer_invoices
list_customer_payments
list_customers
list_ledger_entry_lines
list_products
list_supplier_invoices
list_supplier_payments
```